Feeling safe for the rest of the event after reporting a problem at Code with Claude 2026 is something the conference team can help with, by arranging an escort or giving other assistance. If outside help is needed, the team can also help the reporter reach local support services, local law enforcement or the venue's security. Both forms of help are offered in the Code with Claude Code of Conduct.